Sessions and tokens from Claude Code run outside Claude Desktop are missing from the counts on the **Desktop usage** page by design. What a third-party (Desktop 3P) deployment does see for that use is whether each member's Claude Code downloaded the organization's settings. Anyone able to open the page finds those records in the **Team** table's exported CSV file and in the column titled **Claude Code in terminals and IDEs**.